When you scope permissions for the people who handle Safety Cases in your own Google Cloud Storage bucket, split them by task. Under the Enterprise Frontier Safeguards (EFS) beta, reviewers must be able to list and read files in five places inside the organization's folder: `review-notices/`, `review-summaries/`, `review-cases/`, `review-responses/`, and `transcripts/`. Read permission should go no wider than that. Anyone who answers a case must also be able to create files, and that permission belongs on a single folder, `review-responses/`.